**Q: An older tutorial told me to put `"includeContext": "thisServer"` in my MCP sampling requests. Still good practice?**

No. In the Model Context Protocol's `sampling/createMessage` request, `includeContext` asks the client to attach context from MCP servers to the prompt, and its `"thisServer"` and `"allServers"` values are deprecated as of protocol version 2025-11-25 (SEP-2596). They will be removed no later than the Sampling feature itself, which is deprecated as of version 2026-07-28 under SEP-2577.

Servers SHOULD leave the field out or set it to the default:

```json
"includeContext": "none"
```

One exception remains. A server SHOULD use `"thisServer"` or `"allServers"` only if the client declares `ClientCapabilities.sampling.context`. If the client hasn't declared that capability, drop the line from your request.